Stale data with no error message is what an owner gets when a regularly delivered export file stops showing up. The remedy is a built-in check: compare the time since the last file with the interval at which files are expected, and raise the matter loudly once that interval has been exceeded. Claude is told to include this check in every scheduled export it sets up under build-connector, one of the skills in Anthropic's Small Business plugin.